A mobile game engineer named Tomasz spends his afternoons watching Claude Code work through long jobs one step at a time. He would like several pieces to proceed side by side, with limits that hold even when he looks away.

The Anthropic webinar "Claude Code Advanced Patterns: Subagents, MCP, and Scaling to Real Codebases," available on demand, addresses this with two Claude Code features, subagents and hooks, which it presents as the means of orchestrating multi-step work. According to Anthropic's description, the session teaches how the two turn Claude Code into an orchestrator in three ways: running parallel tasks, enforcing guardrails, and chaining tool calls "without babysitting every step." For Tomasz, parallel tasks match his wish for side-by-side work, guardrails match the limits he wants, and chained tool calls cover the stretches where he now supervises each move.